# How to install a marketplace plugin in Cowork and connect its services

A plugin is a package that adds capabilities such as skills and connectors to Cowork. A connector is an MCP server that lets Claude reach an external service. These steps take a plugin from the marketplace to working order.

1. **Go to the Plugins page.** In the Cowork sidebar, open **Customize**, then select **Plugins**. This page handles browsing, installing, and uploading.
2. **Browse.** Select **Discover** to view what's on offer. Anthropic's official catalog is the default marketplace, and you can add others by URL.
3. **Install.** Select the plugin you want and click **Install**.
4. **Set up connectors separately.** The **Install** button neither adds a connector nor signs you in to one. When the plugin includes connectors, open its **Connectors** tab after installing and add or connect each of them.
5. **Look over what you got.** Open the installed plugin to see its skills, connectors, agents, and hooks.

## Controlling it afterward

You have two levels of control. **Disable plugin** switches off the entire plugin. Connectors are handled one at a time: the **Connectors** tab lets you connect or disconnect each on its own. For a plugin with two connectors where you only use one service, connect that one and leave the other disconnected.

## Using it outside Cowork

Cowork saves the installed plugin to your account. Its skills and connectors therefore show up in chat and in Claude Code too.